**Briefing: the reconciliation dashboard built by tres-recon-gaps**

*What it is.* The tres-recon-gaps skill in the TRES Finance plugin for Claude Code shows reconciliation gaps (differences between ledger and on-chain balances) in a dashboard. Claude is told to generate it every time as a standalone `.html` file, with no fallback to an inline widget, using the visual spec in `references/html-template-notes.md`. The file reaches the user through `present_files`.

*Top of the page.* The look is a dark financial dashboard. A sticky header carries the target date and a badge with the refresh timestamp. Five summary metric cards report:

- net fiat gap
- positive gap count
- negative gap count
- asset group count
- pending transaction count

*Toolbar and body.* The toolbar has search, a direction filter and a platform filter. When the results were limited to particular assets, a visible badge such as `Filtered: ETH, USDC` appears there as well. The gaps sit in collapsible sections, one group per asset, and the group with the largest absolute net fiat gap comes first, followed by the rest in descending order.

*Row actions.* Each row ends in a column with two buttons, a blue Plug and a purple Auto-fill. A click on either one puts a ready-to-paste prompt on the clipboard and shows this toast: "Prompt copied — paste it in the Claude chat to resolve this gap."

*Limit to keep in mind.* The HTML sends no HTTP requests and serves purely as a display interface. All mutations take place in Claude, after the user has pasted the copied prompt.